When a new AI idea reaches legal, such as a sales team wanting to score leads automatically, counsel can get back its risk tier, whether it matches the team's registry or falls in a gap, the conditions required, and whether it needs an impact assessment. The classification is approved, conditional or never, and missing assessments are flagged. The AI Governance Plugin (`ai-governance-legal`) in Anthropic's claude-for-legal GitHub repository does this with its `use-case-triage` command:

```
/ai-governance-legal:use-case-triage "Sales team wants to use AI to score leads automatically"
```